**Picking up items left unacknowledged**

Claiming a work item and acknowledging it are separate events in a self-hosted Claude Managed Agents environment (beta), so an item can be claimed and then never acknowledged. The SDK work poller, which pulls sessions from the environment's queue, can take such items back. You tell it how many milliseconds may pass without an acknowledgment, and items that exceed that span are reclaimed. A value of 30000, for example, targets items unacknowledged for 30 seconds. In Python the option is `reclaim_older_than_ms`; the TypeScript and Go names are `reclaimOlderThanMs` and `ReclaimOlderThanMs`.